**An app I installed from a Claude artifact wants "Full access to this computer." Anthropic vets these, so it's safe to allow?**

No, Anthropic doesn't review apps before you install them. Allow full access only if you trust everyone who wrote the app.

In the Install as app beta, full access is the highest permission tier. An app that has it can run any program and read, change, or delete your files without asking each time. It also covers the other permissions (notifications, keyboard shortcuts, floating over other windows, and the menu bar item or system tray icon), unless you or your organization turned them off. On Team plans, full access is off by default until an admin enables it.